**We get requests for work we don't even do. Does the lead skill just filter those out?**

It does not. The speed-to-lead skill in Anthropic's Small Business plugin treats sorting an inquiry as out of scope and sending nothing as a mistake. To the prospect, silence feels like being ignored, and in a small market it leads to the review saying "nobody ever got back to me." Claude is told to draft a short, honest reply, which can point to another provider:

```
Straight answer: commercial kitchen refrigeration isn't something we're
certified for. Basin Cooling handles this — ask for Teri, tell her I sent you.
```

According to the skill's gotchas file, owners consistently report referral flow coming back from replies like this.